**Plugins API availability**

The Claude Plugins API, which includes Create Plugin (`POST /v1/organizations/plugins`) for uploading an organization-owned Plugin, is available to Claude Enterprise organizations only. Two kinds of organization are excluded by name. The first is a Claude Platform organization, also called a Claude Console organization. The second is any organization that has HIPAA readiness enabled.